An innovation manager at a grocery group launched a trial of an AI tool to real enthusiasm. Months later the trial is still a trial, and he wonders whether his company is unusually bad at this.

Anthropic's article announcing its Enterprise AI Transformation Guide for Retail suggests that his experience is the common one. It states, "Most enterprise AI initiatives start strong and stall fast." Anthropic said it had spent the past year working with retail organizations at different stages of that journey. Some were stuck in what it called "pilot purgatory", where a trial does not move beyond the pilot stage. Others were scaling AI across thousands of employees.

The manager's company resembles the first group. The guide documents what the organizations pulling ahead are doing differently.